The Decision & Notification subskill of Anthropic's Prior Authorization Review Skill has one required input file, `waypoints/assessment.json`, which is the consolidated assessment written by Subskill 1. It needs no tools, since it only generates documents. The file is loaded like this:

```python
import json
from datetime import datetime, timedelta

with open('waypoints/assessment.json', 'r') as f:
    assessment = json.load(f)
```

Claude is instructed to verify three things: the file exists, it has a recommendation field, and clinical data is available. If something is missing, the instruction is to display "Assessment not found - Please complete Subskill 1 first." and exit the subskill.